**Taking a User out of an RBAC Group with the Claude API**

Taking a User out of an RBAC Group through the Claude API is done with a DELETE request whose path names both the group, as `{rbac_group_id}`, and the User, as `{user_id}`:

```
DELETE /v1/organizations/rbac_groups/{rbac_group_id}/members/{user_id}
```

If an identity provider provisioned the group, giving it the source type `"scim"`, the API offers no way to alter its membership. Among the Claude API's organization endpoints, this call goes by the name Remove RBAC Group Member.